**I'm new to this. How do I get the current signed state of our Access Transparency log?**

You want the latest checkpoint, a short signed statement that commits to every entry in the log so far. The transparency log is a beta feature read through the Compliance API, and the endpoint is `GET /v1/compliance/transparency_log/checkpoint`. With curl:

```bash
curl --fail-with-body -sS \
  "https://api.anthropic.com/v1/compliance/transparency_log/checkpoint" \
  -H "x-api-key: $ANTHROPIC_COMPLIANCE_ACCESS_KEY" \
  -H "anthropic-version: 2026-10-21"
```

Use a Compliance Access Key with the `read:compliance_activities` scope. An organization-level key reads its own log as shown, while a parent-organization key must add the `organization_id` query parameter to name one child organization. Expect a `404` until the first Access Transparency event after enablement has been recorded, since that event creates the log.